Token-trimming levers on Claude Platform, such as image resizing, tool search, context editing and compaction, remove tokens that never influence the answer, and doing so rarely lowers output quality. Savings are less certain: some of these levers saved no money when Anthropic measured them. They also interact with the prompt cache and with each other. Evaluate each change by its net effect, and run cache diagnostics afterward to confirm that the cached prefix survived.